A developer at a small startup has a question about one particular component of the Model Context Protocol (MCP). She has been guessing at the right people from commit histories and old chat messages, and she wants a reliable list instead.

The current MCP Maintainers and Working Groups are recorded in the maintainer list in the modelcontextprotocol/modelcontextprotocol GitHub repository:

https://github.com/modelcontextprotocol/modelcontextprotocol/blob/main/MAINTAINERS.md

Maintainers are the people who steward specific areas of MCP, such as SDKs, documentation or Working Groups, and they make decisions for their area independently. Working Groups develop concrete solutions, such as Specification Enhancement Proposals (SEPs) for changing the specification, or implementations. Opening that list shows her who currently holds these roles and which Working Groups exist.